Omar, a systems administrator, has been asked to remove a developer's coding session history today. The automatic cleanup won't reach it for a while, so he has started deleting hidden files one by one.

The `claude purge` command in Claude Code (v2.1.288 or later) does most of this work. It removes session data without waiting for the retention sweep, the automatic cleanup governed by `cleanupPeriodDays`. A purge deletes:

* transcripts and auto memory in `~/.claude/projects/`
* entries in the `tasks/`, `debug/`, and `file-history/` folders in `~/.claude/`
* prompt history in `~/.claude/history.jsonl`
* project entries in `~/.claude.json`

Omar runs it signed in as the developer, with Claude Desktop and all Claude Code sessions closed. It removes most session data, not all: `~/.claude/jobs/`, `~/.claude/paste-cache/`, the Claude Desktop data folder, and Cowork data are among what remains.